**`passWord` and `password` in the Zoom Meeting SDK for Web**

`passWord` and `password` are two spellings of the meeting password field in the Zoom Meeting SDK for Web. The zoom-meeting-sdk-web skill, part of the partner-built Zoom plugin in the anthropics/knowledge-work-plugins repository, warns that the spelling depends on the view. Client View, the full-page integration, uses `passWord` with a capital W. Component View, the embeddable integration, uses lowercase `password`.

```javascript
// Client View
ZoomMtg.join({ signature, meetingNumber, userName, passWord });

// Component View
await client.join({ signature, sdkKey, meetingNumber, userName, password });
```